Separating cache creation, cache reads, uncached input and output in an organization's Claude API costs is possible with the legacy `GET /v1/organizations/cost_report` endpoint, provided that the request groups by `description`. Token cost items then carry `"uncached_input_tokens"`, `"output_tokens"`, `"cache_read_input_tokens"`, `"cache_creation.ephemeral_5m_input_tokens"` or `"cache_creation.ephemeral_1h_input_tokens"`. The field holding that label is `token_type`. It stays `null` on non-token costs and on reports that aren't grouped by `description`.

```json
{
  "cost_type": "tokens",
  "token_type": "cache_creation.ephemeral_1h_input_tokens"
}
```